**`Resource temporarily unavailable` in a runner start script**

`Resource temporarily unavailable` is an operating-system write error that can appear in a start script launching `claude self-hosted-runner` or the orchestrator of a Claude Code self-hosted environment. The script shares its stdout or stderr with the process it starts, and that process has switched the shared pipe or socket to non-blocking mode. Once the pipe is full, a write from the script fails instead of waiting, and under `set -e` the script exits. Self-hosted environments are in public beta on Team and Enterprise plans.